You might kick off a long-running Claude Code task from a browser on the web, or from the Claude mobile app, and later want to continue it at the command line. Provided you have a claude.ai subscription, which this feature requires, the task can be brought into your terminal. The feature is Teleport, and the command that runs it is:

```bash
claude --teleport
```